The REST API runbook of the partner-built Zoom plugin, in Anthropic's knowledge-work-plugins repository, addresses a specific puzzle: a resource is visible in the Zoom UI, yet the API reports it as not found. According to the runbook, a top cause is an ID type or encoding mismatch. The type mismatch concerns Zoom's two meeting identifiers, the numeric Meeting ID and the Meeting UUID; the encoding mismatch concerns how a UUID is URL-encoded in the request.